**The opening sequence of the corporate-legal cold-start interview**

The corporate-legal plugin in Anthropic's claude-for-legal repository prescribes how Claude begins `/corporate-legal:cold-start-interview`, the skill that sets the plugin up.

**First, the preamble.** Claude's instructions are to show no more than 3-4 short lines before asking anything. They identify the intended users as people supporting M&A deals, board and corporate governance, public company compliance and entity management, and they refer everyone else to `/legal-builder-hub:related-skills-surfacer`.

**Second, the choice.** The preamble asks "Quick or full?" and Claude is to show nothing further until the user picks.

**Third, the orientation.** Once the path is chosen, Claude explains what the plugin keeps: a practice profile covering materiality thresholds, consent style and board format, along with per-deal folders with diligence grids, closing checklists, disclosure schedules and a compliance calendar. The user also hears that the answers go into a plain-text file which the plugin's skills read every time, and that they remain changeable.

**Fourth, the questions.** Each turn is capped at 2-3 answerable prompts. Subparts are counted individually, so a five-part question is five questions. If the prompts do not fit on one screen, there are too many, and tap-through questions are preferred where possible.

**At any point, a pause.** The user is told up front that "pause," "stop" or "let me come back to this" will save progress. The partial configuration goes to `~/.claude/plugins/config/claude-for-legal/corporate-legal/CLAUDE.md`, with `[PENDING]` on unanswered fields, a different marker from `[PLACEHOLDER]`. This comment heads the file:

```
<!-- SETUP PAUSED AT: [section name] — run /corporate-legal:cold-start-interview to resume -->
```